**One tap to see all coding sessions**

Every morning on the train, freelance developer Amara opens Claude on her Android phone and navigates over to look through her coding sessions. She would like a shortcut that goes straight to that list.

The link for this is the shortest of the Code routes:

```
claude://code
```

In the Claude mobile app, on iOS or Android, `claude://code` opens the Code tab on the session list. The Code tab is the part of the app that holds Claude Code sessions. Amara can put the link in a shortcut, and it can equally be used from a web page or a third-party app.

She doesn't need a session ID or any parameters, since she wants the overview and not a particular session. Her account must have Claude Code access, or the link won't work.